**Pre-build checklist: four things to confirm on disk before rendering a claude-api eval report**

Several display problems in the eval report of the claude-api skill (the `report.html` produced in `/claude-api build-eval`) originate in files and directories that exist before the report builder runs. A variant here means one version of the app under test, such as the baseline or a later change.

- [ ] **Every variant directory is called `baseline` or `v<N>`.** The full viewer ignores any other name and prints no warning. A directory named `shorter-prompt` simply disappears, and the header reports "1 variant" for a run of baseline plus one. Renaming it to `v1` and rebuilding restores it.

- [ ] **Every variant other than the baseline has `change.md` / `change.patch`.** Clicking a non-baseline row in the full viewer's Summary table opens a drawer with a diff and a rationale, and these files are where that content comes from. If they are missing, the drawer opens with nothing in it.

- [ ] **Each result's `grade` maps metric ids to numbers.** The required form is `{metric_id: number}`, for example, with a metric id of your own:

  ```json
  "grade": {"tone": 0.8}
  ```

  A bare `0.8` or a string does not display. The full viewer shows dashes in the Eval table's metric columns, and the lite report leaves the variant's column blank.

- [ ] **The runner emits every perf field, and metrics have readable names.** In the full viewer's Eval table, a perf column made up entirely of `$0.000` or `0` indicates that the runner never wrote that field. If a metric id would puzzle a reader in the metric panel above the table, give that metric a `label`.